Docblocks and `use` statements in a PHP wine-pairing widget mention a nested SDK class for the body of a chat message, along with a matching PHPStan type. After the SDK upgrade for API version `2026-10-21`, those names no longer resolve, and the developer suspects a broken install.

The install is fine: the content classes were renamed.

| Old name | New name |
| --- | --- |
| `MessageParam\Content` | `MessageContentParam` |
| `BetaMessageParam\Content` | `BetaMessageContentParam` |
| `ContentShape` (PHPStan type) | `MessageContentParamShape` |

The PHPStan types of both classes take the new class name, and the last row is an example. The developer therefore updates imports and annotations together. `MessageContentParam` is found in `Anthropic\Messages`, and the beta class `BetaMessageContentParam` is in `Anthropic\Beta\Messages`.